**Surely adding an allow entry to a Claude Tag Bundle can only widen access, never shrink it?**

It can shrink it. When you omit `methods`, an allow entry limits its hosts to `GET`, `HEAD` and `OPTIONS`. In an Anthropic-hosted environment, a `POST` that previously worked only because the environment's network access setting permitted it is then refused, unless another allow entry or a Bundle credential matches it. If Claude needs to send `POST` requests to the host, list that method when you add the entry through `POST /domains` in the Claude Tag API (beta, Claude Enterprise organizations only):

```json
{
  "match": {
    "hosts": ["api.example.com"],
    "methods": ["GET", "HEAD", "OPTIONS", "POST"]
  },
  "action": {"type": "allow"}
}
```